**Q: Can I narrow the Claude Enterprise token usage report to a few people or models, or do I have to download everything and filter it myself?**

You can filter in the request. The legacy `GET /v1/organizations/analytics/usage_report` endpoint accepts these filters, among others:

- `models[]`: the models to include. The default is all models.
- `products[]`: the product surfaces to include. The default is all products.
- `user_ids[]`: specific users, identified by tagged user ID.
- `slack_channel_ids[]`: usage that originates from specific Slack channels.

```
GET /v1/organizations/analytics/usage_report?starting_at=2026-03-01T00:00:00Z&user_ids[]=<tagged user ID>&models[]=<model>
```

Every array parameter on this endpoint takes at most 100 items. To see separate values as well, add `group_by[]=model`, `group_by[]=product` or `group_by[]=slack_channel_id`.